A reconciliation analyst wants to mark an existing counterparty in TRES Finance as a vendor as well. It already carries two categories, and in his upload file he enters only the new one, assuming the others will stay.

They won't. The TRES GraphQL mutation `setCustomAccountNameLabelTags` is a replace operation, not an append:

```graphql
mutation SetContactTags($identifier: String!, $tags: [String]!) {
  setCustomAccountNameLabelTags(identifier: $identifier, tags: $tags) {
    accountTxsSummary {
      accountIdentifier
      displayName
    }
  }
}
```

If a contact has the tags `["Exchange", "Custodian"]` and the import file has `["Vendor"]`, the old tags are overwritten. The `tres-import-contacts` skill in the TRES Finance plugin for Claude Code tells Claude to warn about this for contacts being updated that already have tags. That instruction sits in the existing-contacts check, which is skipped for imports under 50 rows. To keep all three tags, the analyst lists them all, separated by commas, in the Contact Tag cell.